To chart Claude Code usage by team, Lucía wrote a login script that injects each developer's group under a `user.groups` key in `OTEL_RESOURCE_ATTRIBUTES`. After the company moved to a Claude apps gateway, her values stopped showing up and different ones took their place.

In sessions signed in to a Claude apps gateway through `/login`, the Claude Code CLI stamps its OpenTelemetry exports with the authenticated identity. `user.id` is the subject from the identity provider (IdP), `user.email` is the signed-in email, and `user.groups` holds IdP group membership as a comma-separated string. Each export also carries `identity.source: gateway-oidc`.

The gateway identity is applied last, so `user.*` and `identity.*` keys set through `OTEL_RESOURCE_ATTRIBUTES` are ignored on those sessions. Lucía can chart the gateway's `user.groups` values, and put any extra labels under other keys, such as `department` or `team.id`.